`SetupCheckWritesItsProbe`, `SetupCheckListsItsProbe` and `SetupCheckRemovesItsProbe` give the transcripts role its setup-check permissions in the Enterprise Frontier Safeguards (EFS) template for a customer-held S3 bucket on Claude Platform. All three require the source identity (session job label) `anthropic-efs-transcripts-check` and reach only `transcripts/test-setup/*`. The first allows `s3:PutObject` with SSE-KMS, the stack's key ARN and `If-None-Match`. The second allows `s3:ListBucketVersions`. The third allows both `s3:DeleteObject` and `s3:DeleteObjectVersion`.